**Setting a role on an implicit default-workspace membership**

Suppose a service account belongs to the default workspace implicitly and needs a specific role there. In the Claude API, the way to set that role is to add the account explicitly using `POST /workspaces/{workspace_id}/service_accounts`. The role-change call at `POST /v1/organizations/workspaces/{workspace_id}/service_accounts/{service_account_id}`, known as Update Service Account Workspace Member, does not cover this case, because explicit memberships are the only ones it can update.